**Folder trust check for teammate definitions in Claude Code**

When Claude Code brings back a stopped agent team teammate, it checks whether the folder holding the teammate's subagent definition file has saved trust. Without it, the definition isn't re-applied, and the teammate runs with the team-essential tools and no custom instructions. The check covers definitions stored in the `.claude/agents/` directory of the project and in the `.claude/agents/` directory of a folder added with `--add-dir`. Trust granted higher up doesn't count: accepting the trust dialog for a parent folder does not satisfy the check.